The Claude Cookbook entry titled "latency optimization on the Claude API" is a notebook that developers can run, published at https://platform.claude.com/cookbook/latency-optimization-latency-optimization. It builds a latency eval for a sample agent. Latency is the time a model takes to process a prompt and generate an output, and an eval (short for evaluation) is a test that measures a system's performance. Because the notebook is runnable, a developer can execute its steps and watch the evaluation take shape around the sample agent.